The Description and Discernment lesson in Claude Academy's "AI Fluency for Creative Work" course leaves you with a toolkit of two things: a described practice and explicit standards. The following lesson points that toolkit at an actual decision about one real piece of work. It asks whether AI belongs in that work, where it belongs, and what responsibilities follow.